**Code review: a shell snapshot script for the Claude Admin API**

The submitted script prints an overview of an Anthropic organization with the `ant` CLI. Four of its command names are wrong, and its credential cannot cover every line.

```bash
# Submitted (incorrect)
export ANTHROPIC_API_KEY=sk-ant-admin...
ant beta:organization:members list
ant beta:organization:usage list
ant beta:organization:service_accounts list
ant beta:organization:federation-rules list
```

**Members.** The resource is named `users`, as in `/v1/organizations/users`, and its commands are `list`, `update` and `remove`. Invites are worth including; they use `:invites` with `create`, `list` and `delete` against `/v1/organizations/invites`.

**Usage.** The beta usage and cost analytics commands include an `analytics` segment, mirroring `/v1/organizations/analytics/usage` and `/v1/organizations/analytics/cost`.

**Service accounts.** The CLI spells the name with a hyphen. `/v1/organizations/service_accounts` also requires an `org:admin` OAuth bearer token for `create`, `list` and `archive`; an API key is rejected.

**Federation.** Workload identity federation is grouped under one parent, as in Python's `client.beta.organization.federation` with `.issuers` and `.rules`, even though `/v1/organizations/federation_issuers` and `/v1/organizations/federation_rules` are flat paths. Both resources support `create`, `list` and `archive`, and both are OAuth-only.

```bash
# Corrected command names
ant beta:organization:users list
ant beta:organization:invites list
ant beta:organization:analytics:usage list
ant beta:organization:analytics:cost list
ant beta:organization:service-accounts list
ant beta:organization:federation:issuers list
ant beta:organization:federation:rules list
```

Run the last three commands with the token in `ANTHROPIC_AUTH_TOKEN` and with `ANTHROPIC_API_KEY` unset, because the CLI uses the API key when both are present.